To tell Claude that a connection attempt was declined or failed, a connector that supports signing in with Claude (beta) sends the browser back with an error such as `error=server_error` or `error=access_denied`. Two requests are in play: Claude's request to your authorization server, and your own sign-in request to `auth.claude.com` nested inside it. The destination and state value for an outcome redirect come from the first of these. Look up Claude's saved request and use its `redirect_uri` and `state`.